**Reply to a colleague: "What do I need to know before I touch the worker?"**

Hi Dana,

You asked what sits behind the self-hosted sandbox we use with Claude Managed Agents. Start with the declaration, which has this shape:

```
config: {type: self_hosted}
```

The sandbox also uses `ANTHROPIC_ENVIRONMENT_KEY`, so expect to see that name in the deployment settings.

In code, you will meet `EnvironmentWorker.run` and its companion `handle_item`, the poller written as `environments.work.poller(drain)`, and `beta_agent_toolset`. From a terminal, the `ant` CLI, which is Anthropic's command-line tool, offers two matching commands:

```
ant beta:worker poll
ant beta:worker run
```

Self-hosted sandboxes support webhook-driven wake as well. If you work on that, learn the webhook feature as a whole: registering an endpoint, verifying HMAC signatures, the event types that are supported, and the delivery semantics.

Memory is the next area. Claude Managed Agents treats it as a resource with a shape, a scope and a lifecycle of its own. For memory stores in a self-hosted sandbox, the relevant names are `ANTHROPIC_WORK_SECRET`, `memory_sync_interval` and `memory_sync_deletions`. Note that `ANTHROPIC_WORK_SECRET` and `ANTHROPIC_ENVIRONMENT_KEY` are two different names, and the first is the one tied to memory stores.

Finally, security is divided between us and Anthropic. As the customer, we own hardening, egress, key custody and trust boundaries. There are things that Anthropic cannot do for a self-hosted sandbox, so please raise any change to those four areas with the team before merging it.

Sam